Marta is converting a Claude Code `Stop` check from a single model call into one that can open files. Her old prompt told the model to flag conditions that could never be met, and she wonders how much of that wording carries over and how long the new check may dig.

She is moving from a prompt hook to an agent hook (`type: "agent"`), an experimental type that spawns a subagent. The decision format stays the same, with `"ok"` and `"reason"`:

```json
{"ok": false, "reason": "what remains to be done"}
```

The subagent runs for up to 50 tool-use turns. One piece does not transfer. On `Stop` and `SubagentStop`, a prompt hook can add `"impossible": true` to mark a condition as unsatisfiable so the turn ends. Agent hooks don't support the `impossible` field, so Marta should remove that instruction from her prompt.